How your requests reach the Claude Files API determines which audit trail to enable. Calls made with a Developer API key, through a CLI sign-in or in the Claude Console are recorded in the Compliance API's Activity Feed once the Compliance API is on. Traffic through Claude Platform on AWS calls for switching on AWS CloudTrail data events. For Claude Models on Google Cloud (Anthropic managed), enable Data Access logs in Cloud Audit Logs. Because those Google logs can miss work done in the Claude Console, also turn on the Compliance API and read its Activity Feed for Console actions.